"Building Effective AI Agents," a guide from Anthropic, names a case in which a single-agent system (one AI agent handling the whole task) should be avoided: when the perfect answer is needed on the first try, 100% of the time. For complex problems or the highest level of accuracy, it points teams to a multi-agent architecture, in which several specialized agents share the work. The guide adds a check before scaling up, which is to consider whether adding specialized skills to the single agent might meet the accuracy requirements more efficiently.